**Q: I've already built with tools and MCP servers. Aren't Claude Skills just another name for tools?**

No, they sit at a different level. People who have learned tools and MCP (Model Context Protocol) often wonder what Skills add, and the main answer is that a Claude Skill is higher-level than an individual tool. A Skill combines instructions, code and resources in one package, so Claude gets guidance on how to do a task together with helper scripts and supporting material for doing it.

Skills and tools also aren't rivals. Claude Skills depend on one tool in particular: the code execution tool has to be enabled for a Skill to work.